# A mentoring conversation about leftover blocks

Two engineers look at a streamed response from server-side fallback, the beta (`server-side-fallback-2026-07-01`) on the Claude API and on Claude Models on Google Cloud (Anthropic managed) that retries a refused request on another model. `claude-fable-5` refused partway through, and `claude-opus-4-8` continued after the `fallback` block that marks the handover.

**Junior:** Our non-streaming turns go back untouched. Why edit this one?

**Senior:** Edits matter only after a refusal partway through a stream. That is when the first model's blocks end up ahead of the last `fallback` block.

**Junior:** Do I delete everything before it?

**Senior:** No. `text` stays, the `fallback` block stays in place, and every block after the last one stays, whatever its type.

**Junior:** There's a `tool_use` before the handover. Should I run it and send the result?

**Senior:** Leave that block out, and send no `tool_result` for it.

**Junior:** Is `server_tool_use` the same?

**Senior:** That depends on whether it has a result. With one, keep the pair. Without one, remove it.

**Junior:** What about the first model's thinking?

**Senior:** Both `thinking` and `redacted_thinking` before the last `fallback` block are omitted.

**Junior:** And this `connector_text`? It looks like ordinary text.

**Senior:** It holds the text that some responses have between tool calls. It doesn't share the rule for `text`, though: ahead of the last `fallback` block, it is left out.

**Junior:** Any exception to remember?

**Senior:** If a request enables Resumable Messages, different rules decide which blocks stay in `content`.